The `computer_20251124` tool version is the only route to computer use, Claude's screenshot, mouse and keyboard control of a desktop, on four models. They are Claude Opus 4.5, Claude Opus 4.6, Claude Opus 4.7 and Claude Sonnet 4.6, and none of them can use the `computer_toolset_20260801` toolset. This version requires a beta header. The computer use tool lists two beta headers in total: `computer-use-2025-11-24` and `computer-use-2025-01-24`.